The engineer behind a bike-shop repair assistant has heard that resending a refused request to another Claude model can be cheaper, and wants to know what to switch on.

That saving is fallback credit: a retry that sends the refusal's credit token is billed at cache read prices, which vary by model. Because the feature is in beta, requests need the beta header `fallback-credit-2026-07-01`. The Python SDK takes it through the `betas` list of `client.beta.messages.create`:

```python
client = anthropic.Anthropic()

response = client.beta.messages.create(
    model="claude-opus-5-5",
    max_tokens=1024,
    cache_control={"type": "ephemeral"},
    messages=[{"role": "user", "content": "How do I true a wobbly wheel?"}],
    betas=["fallback-credit-2026-07-01"],
)
```

Anthropic's example sends this header on the first request as well as on every retry. A retry also passes the token, read from `response.stop_details.fallback_credit_token`, in the `fallback_credit_token` parameter.